**Authenticating a call to the Claude Enterprise token usage report**

Proving identity to the Claude API's legacy token usage report for Claude Enterprise organizations takes an API key with the `read:analytics` scope, sent as a bearer token. In cURL, with the key held in an environment variable, the call looks like this:

```bash
curl -G https://api.anthropic.com/v1/organizations/analytics/usage_report \
    -H 'anthropic-version: 2026-10-21' \
    -H "Authorization: Bearer $ANTHROPIC_API_KEY" \
    -d 'starting_at=2026-09-01T00:00:00Z'
```

The value `2026-10-21` travels in an optional header, `anthropic-version`, while the credential goes in `Authorization: Bearer $ANTHROPIC_API_KEY`. This endpoint is legacy; `GET /v1/organizations/analytics/usage` is the choice for new work.